Someone who has lost a token can't recover it by fetching the Claude Tag Bundle credential that holds it. The Claude Tag API (beta, restricted to Claude Enterprise organizations) omits secret fields from the credentials that it returns. A `bearer` header's `value` is missing, a Google service account's `key` is missing, and a `basic` credential comes back without its `password` and even without its `username`. All of these fields live in the credential's `auth` object, which is the part that responses trim.